A podcast format, a talk show, a classroom, a game show or a branded meeting experience inside Zoom calls for an app that controls how the meeting's video is displayed. As the Zoom plugin's Immersive Experiences guide describes it, an app can take over the meeting's video display to build any of these custom layouts, and the tool for doing so is the Zoom Layers API. The Zoom plugin is a partner-built Claude plugin in Anthropic's knowledge-work-plugins repository.